"Scale impact" is the third part of The Enterprise AI Transformation Guide for Life Sciences from Anthropic. Its theme is the move from isolated wins to AI across discovery, clinical and regulatory work. The part covers how to structure centers of excellence with cross-functional representation, how to build upskilling programs such as hackathons, mentorship or rotations, and how to govern AI that can scale.